Tokens and other authentication credentials for an agent's Model Context Protocol (MCP) servers, the services that supply its tools, need a home in Claude Managed Agents. That home is a vault. On a self-hosted server, storing OAuth tokens as an `mcp_oauth` vault credential is only part of the setup. The token endpoint's exact hostname also belongs in `mcp.allowed_hostnames`. Without that entry, the server can't refresh the access token, and the agent loses access once the token expires.